The statistical-analysis skill in Anthropic's Data Analyst plugin lists four period-over-period comparisons for identifying trends. Week-over-week (WoW) compares to the same day last week. Month-over-month (MoM) is described as "Compare to same month prior." Year-over-year (YoY) is called the "gold standard for seasonal businesses." Same-day-last-year compares a specific calendar day with its counterpart a year earlier.